When a request for a Claude review on GitHub seems ignored, check where, by whom, and on what it was posted. Inline diff comments, review bodies, and edited comments aren't accepted, nor are comments from bots. Claude asks GitHub about every commenter and requires write, maintain, or admin permission on the repository. The pull request also has to be open. These rules apply to all comment commands of the managed Code Review service, including `@claude review`, which belongs in a new top-level pull request comment.